**Q: I'm new to this and the abstract explanations aren't clicking. Could you walk me through one concrete question going through a RAG setup with Claude?**

Take a company's financial report that has already been split into smaller pieces, called chunks, during preprocessing. One of those chunks covers "Risk Factors". A Retrieval Augmented Generation (RAG) flow then goes like this:

1. A user asks, "What risks does this company face?"
2. Your application searches through the chunks and finds the one about "Risk Factors".
3. The application includes only that section in the prompt to Claude, along with the question.

The rest of the report is never sent for this question. Be aware that a single chunk can lack context, since a "Strategy Outlook" section might explain how the company plans to handle those risks.